**Q: I made a new personal Claude account with a different email and exported everything from my old one. Where do I upload the export?**

There's nowhere to upload it. Data exported from Claude can't be imported into another personal Claude account, and Anthropic doesn't support migrating data from one personal account to another. The export gives you a downloaded copy of your conversation and account data, but it won't bring your old chats into the new account.

A different case is joining a Team or Enterprise organization. There, much of your work (though not all of it) can be brought straight into the organization's workspace without an export, as long as your personal account and the organization use the same email address.